**Does the clinic need a server for the agent's scripts?**

While planning a veterinary clinic's scheduling agent on Claude Managed Agents, a developer learns that keeping the agent responsive during slow work involves scripts. She starts budgeting for a machine to execute them.

No such machine is needed for the scripts, because Anthropic's servers run them. In a session with async tools (beta on select models, turned on with `async_tools` set to `{"type": "enabled"}` at creation), the agent can't call its tools directly. It writes short scripts, and those scripts make the calls.

This applies to all three kinds of tool: built-in tools, MCP tools, and custom tools. Calls to any of the three can run while the agent continues, so the clinic's custom calendar tool and its MCP supplier tool both qualify. Her application still has to answer any call that needs a confirmation or a result from it.